Renaming components across forty files, a frontend developer has clicked "accept" so many times that he has stopped reading. He trusts the file changes, but he still wants a say before Claude runs something riskier in his terminal.

Accept edits mode (settings key `acceptEdits`) in the **Code** tab of Claude Desktop, which is Claude Code, is meant for faster iteration when you trust file changes. Claude auto-accepts file edits along with common filesystem commands like `mkdir`, `touch`, and `mv`. Outside a cloud session, it still asks before running other terminal commands that aren't read-only.

He should expect fewer questions if he moves the work to the cloud. In most cloud sessions, Accept edits lets Claude run most shell commands and make most file edits without asking. He picks the mode from the selector under the prompt box or from **Permission mode** in the **+** menu.